**Questions and answers for administrators: Claude memory data on Team and Enterprise plans**

**What does audit logging capture about memory?**
Audit logging exists on Enterprise plans only. It logs each time owners turn org-level memory controls on or off. Memory entries, the items Claude saves from chats for later use, fall under standard conversation access logging. Edits that individual members make to their memory aren't logged.

**Do exports contain memory?**
Yes. Standard conversation history exports include memory entries.

**How are the entries stored?**
They are encrypted at rest.

**A member deleted a conversation. Did the related memories go with it?**
No. Entries generated from a conversation remain after it is deleted, and the same holds when a retention period causes the deletion. Members can delete individual memories themselves while memory is on.

**Does our custom data retention period reach memory?**
It does if the period covers chats and the new unified Claude experience is on for the organization. Under those conditions it applies to current members' memory, with project memory as the exception. Project memory is deleted together with its project, including under a data retention period that covers projects.

**Does turning memory off for the organization stop all memory in Claude?**
It stops Claude from using and saving memory for all users, and no user can turn it back on individually. Claude products with their own memory, like Claude Tag and Claude Science, aren't affected, and some projects also go on using their own project memory.